Sofia builds container images for her company's agents. During staging she sees an agent hit a blocked host and then ask for a new network rule, and she wants to know how it learned to do that.

The answer is in the image. The `openshell-policy` quickstart in Anthropic's claude-quickstarts repository, which runs Claude Managed Agents sessions in NVIDIA OpenShell sandboxes, defines its image in `sandbox/`. It is the image from the `../openshell` demo with one addition: OpenShell's policy advisor guide, kept in `openshell-skills/` under the Apache-2.0 license. That guide tells the agent how to propose a rule.

Proposals matter in the quickstart's Discover (staging) phase, where a blocked agent's proposed rule is approved only if the policy with it still proves inside the signed ceiling, the most access that kind of agent may hold. In the Run phase proposals are off.